A nurse informaticist is labeling each Claude Code and Cowork feature for her hospital's staff as fine for patient data, not for patient data, or irrelevant. The hospital is on Claude Enterprise with the HIPAA configuration applied, the setting that brings Claude Code (local mode) and Cowork (local mode) under its Business Associate Agreement (BAA).

Her labels match the three values in the "Coverage under your BAA" column of Anthropic's tables:

- "Covered": the BAA covers the feature, so members can use it to process protected health information (PHI).
- "Not covered": members can use the feature, right away or after an Owner turns it on, but the BAA doesn't cover it and PHI must be kept out.
- "Not available": the feature isn't available while the HIPAA configuration is applied, so the question of coverage doesn't come up.

Only the first value permits PHI.